Used to firewall rules, a network engineer spends an hour crafting a regular expression that matches every internal hostname at her company. She intends to paste it into Claude Code's settings so that auto mode's classifier, which reviews tool calls instead of prompting, will trust those hosts.

The expression is the wrong form for this field. Entries in `autoMode.environment` are prose, not regex or tool patterns, and the classifier reads them as natural-language rules. The right style is the one she would use to describe the infrastructure to a new engineer: say what each thing is and where it lives. She replaces the expression with two readable lines:

```json
{
  "autoMode": {
    "environment": [
      "$defaults",
      "Trusted internal domains: *.corp.example.com, api.internal.example.com",
      "Key internal services: Jenkins at ci.example.com, Artifactory at artifacts.example.com"
    ]
  }
}
```